At a vineyard tour-planning service, IAM roles are grouped by path. A developer wants to file a new transcript-reading role, and the role that runs the template, under a path that echoes the names of the roles Anthropic's stack creates.

That prefix should be avoided. In an Enterprise Frontier Safeguards (EFS) Amazon S3 stack on Claude Platform, the bucket policy refuses every IAM role whose name starts with `anthropic-efs-`. The only exception is roles in the same AWS account that have no path and whose names start with `anthropic-efs-<RoleDigest value>-`, where `RoleDigest` is the 20 characters that make the stack's role names its own.

Any role of the customer's that needs the bucket, including the one that deploys the CloudFormation file, keeps `anthropic-efs-` out of both its name and its path. Editing the bucket policy is no workaround, since it must not be changed after deploying.